**Customize → Plugins: installing from the Anthropic marketplace in Claude Cowork**

Customize → Plugins is where Claude Cowork lists the plugins, or packaged sets of skills, that Anthropic publishes. To install one from the Anthropic marketplace:

1. Go to Customize → Plugins.
2. Browse for the plugin that matches the work.
3. Click Install.
4. Approve the connectors that the plugin uses.

The plugin's skills become available immediately.